**Q: I'm new to this. When Claude Desktop sends data to our collector, can I tell which person it came from? And does Anthropic get that too?**

You can. Claude Desktop on third-party (3P) stamps every record on the Claude tab, Code session, and app streams with two OpenTelemetry resource attributes. `process.owner` is the login name on the operating system. `enduser.id` is the identity of the signed-in user, matching what the app displays in its account menu.

As for Anthropic: no. Both attributes are attached only to the OpenTelemetry export that goes to your collector, and telemetry bound for Anthropic does not include them.